**Q: My renderer outputs RGB at 60 fps. I can pass those buffers straight to the Zoom Video SDK on Windows, right?**

Not as they are. According to the Send Raw Video example in the Zoom plugin from Anthropic's knowledge-work-plugins repository, raw video sent through the Zoom Video SDK on Windows must be YUV420 (I420) planar, in the YUV color space rather than RGB. Planar means the brightness (Y) and color (U and V) data sit in separate planes, so your RGB frames need converting first. The frame rate is also too high: the example gives a limit of up to 30 fps. For size, it lists 90p, 180p, 360p, 720p and 1080p as the supported resolutions.